**Giving one session a different geography from its agent**

Serving a single Claude Managed Agents session from another geography than its agent's, or with no pin at all, has to be arranged at the moment the session is created. A `model` override passed at that point affects that session only, whereas a pin on the agent is the standing choice. No mid-session change is possible, since the pin is fixed for the session's lifetime. In both places the key is `inference_geo`, nested inside `model`.